One step is left in a fleet-maintenance chatbot's client shutdown. The trucking client's environments on Claude Platform are all closed, and the script is about to remove the client's record using the same connection settings that served the client's traffic.

Those settings go through a workspace that has just been archived, and archiving stops all requests through a workspace. The record is a user profile, and the final `DELETE /v1/user_profiles/{id}` has to be sent through a workspace that isn't archived. In Python, the client must be set up for such a workspace before this call:

```python
client = anthropic.Anthropic()

deleted = client.user_profiles.delete(profile_id)
```

The API can still return a `400` at this point. When it does, the script's operator should read the message and follow it, since it can give a time to wait before retrying.